**Reaching localhost or a bare intranet name from Claude Code**

To get a page from `localhost` or from an intranet host like `http://wiki/`, Claude needs a route other than WebFetch, since that tool declines hostnames lacking a dot. Its refusal ends with `To reach a local server, use Bash with curl instead.`, so in most cases the user has nothing to do. The route it names, the Bash tool running `curl`, can reach both local and intranet servers:

```bash
curl http://wiki/
```